The Core Linkages block in `formulas.md`, the formula reference of the 3-statement-model skill in Anthropic's anthropics/financial-services repository, ties the income statement (IS), balance sheet (BS) and cash flow statement (CF) together. CFO, CFI and CFF are cash from operations, investing and financing. Net income starts the operating cash flow, and closing cash must agree across statements and across monthly and annual views.

```
Balance Sheet:        Assets = Liabilities + Equity
Net Income:           IS Net Income → CF Operations (starting point)
Cash Flow:            ΔCash = CFO + CFI + CFF
Cash Tie-Out:         Ending Cash (CF) = Cash (BS Asset)
Cash Monthly/Annual:  Closing Cash (Monthly) = Closing Cash (Annual)
```